A real-estate portal uses an agent to write property descriptions, and the developer wants the words to appear in a preview pane. His first attempt echoes the reply directly and PHP complains about converting an array to a string.

In a Claude Managed Agents event loop, the agent's output arrives in `agent.message` events. With the PHP SDK, `$event->content` is an array of blocks, each with its own `type`. The text is read from `$block->text` on blocks where `$block->type === 'text'`:

```php
foreach ($stream as $event) {
    if ($event->type === 'agent.message') {
        array_walk(
            $event->content,
            static fn($block) => $block->type === 'text' ? print($block->text) : null,
        );
    }
}
```

In this excerpt, `$stream` is the session event stream returned by the beta call `$client->beta->sessions->events->streamStream()`. The type check skips any block that is not text, so only the description reaches the preview pane.